By the time the forecast slides are assembled, the commentary written and the numbers checked, a financial analyst has little of the week left to ask what the numbers mean. Ash Gupta, Director of Financial Planning and Analysis at Advantage Solutions, had the same workload.

According to Anthropic's case study, Gupta was spending about 10 hours every forecast cycle on slides, commentary and validation, a recurring weekly workflow. As a super-user in the company's Claude pilot, he automated the assembly work in Claude and compressed it to under 30 minutes.

"Claude took all of that off our plate," Gupta said. "Now we're doing what finance is supposed to do: finding the insight and driving the decision." He called it a meaningful shift for a team supporting a business the size of Advantage, a retail solutions provider with 60,000 frontline teammates.